Roles available for user provisioning differ between Claude plans and Claude Console. The Team plan has three: Owner, Admin and User. Enterprise plans add Custom, giving Owner, Admin, User and Custom, and this holds for the seat-based plan and for both usage-based variants. Claude Console uses a separate list of six roles: Admin, Developer, Limited Developer, Billing, Claude Code User and User.